Code execution and file creation, available on all Claude plans, supports several common workflows. Claude can build an Excel financial model with working formulas, formatting and charts, turn CSV data into a formatted Word or PDF report with charts and insights, or extract tables and form data from an uploaded PDF into a spreadsheet. A prompt for the PDF workflow is:

```
Extract all the data from this PDF into an Excel spreadsheet and create a 
summary chart.
```

You may need to review and refine the output to meet exact requirements.